A mobile-app studio wants its changelog agent to work with GitHub. The developer has listed the server's address in the agent definition and now needs to grant access to its tools and choose who approves the calls.

A Claude Managed Agents definition does this in two parts. `mcp_servers` declares the MCP server, and a `tools` entry of type `mcp_toolset` grants access by repeating the server's name in `mcp_server_name`:

```json
{
  "name": "Changelog Agent",
  "model": "claude-opus-5-6",
  "mcp_servers": [{ "type": "url", "name": "github", "url": "https://mcp.example.com/github" }],
  "tools": [
    {
      "type": "mcp_toolset",
      "mcp_server_name": "github",
      "default_config": { "permission_policy": { "type": "auto" } }
    }
  ]
}
```

The entry's `default_config` holds the `permission_policy`. With `auto`, as shown, each call is evaluated server-side, and calls to that third-party service can run without review. MCP toolsets default to `always_ask`, which is the setting to keep unless the user asks for fewer approvals.